Attaching something in Claude does not always require opening the "+" menu. A person who already has a file in view can drag it over to the chat window and drop it there. When the item is an image that has been copied, pasting it from the clipboard into Claude uploads it as well. These two routes are drag and drop for files and clipboard paste for images.